A fleet-maintenance help desk reaches Claude through a cloud platform that is neither the Claude API nor Claude Models on Google Cloud (Anthropic managed). Its C# team still wants a declined question passed to a second model.

Server-side refusal fallbacks are documented only for those two platforms. Elsewhere, Anthropic's C# SDK configures the fallback on the client: set `Handlers` on the platform's client and add a `BetaRefusalFallbackHandler` from the `Anthropic.Helpers` namespace. The shape is shown here on `AnthropicClient`:

```csharp
new AnthropicClient {
    Handlers = [new BetaRefusalFallbackHandler { Fallbacks = [new("claude-opus-4-8")] }]
}
```

The handler's `Fallbacks` takes a plain bracketed list of models. Per-conversation state comes from `BetaFallbackState.Create()`, scoped with `using (fallbackState.Use()) { ... }`. One exception applies: a `claude-sonnet-5-5` request that sends `between_tools` can't use this handler.